Version v2.1.277 of Claude Code dropped the `TaskOutput` tool. A settings key had controlled the size of that tool's output, and it was taken out together with the tool. Its name was `taskOutputMaxChars`. Anyone who finds this key in a settings file on v2.1.277 or later is looking at a removed setting for a removed tool.